**Sizing the token budget for a trivia host**

A pub quiz app uses Claude Fable 5.2 (`claude-fable-5-2`) on the Claude API to judge answers and banter with teams. The developer's spreadsheet assumes that the model will reason only on disputed answers, perhaps one message in five, and the app is configured at `high` effort.

That assumption doesn't match this model at this setting. With adaptive thinking, Claude determines per request whether to think, meaning whether to work through the problem before answering. At `high` effort and higher levels, Claude Fable 5.2 thinks before almost every reply.

The spreadsheet should count thinking on nearly all messages, and the full thinking is billed whatever `display` value is set. Effort sets the tokens spent on the whole response, including how often Claude thinks, so it is the setting to revisit. "Almost every" isn't "every", and the app must still handle replies without thinking.